Anthropic's guide "The AI investment firm" describes Claude reviewing transcripts of expert calls for possible material nonpublic information, abbreviated MNPI. Claude flags the passages that might contain MNPI, and the compliance officer reviews what it has flagged. The guide places this alongside the review of surveillance alerts as a compliance use case.